**A session that stays `running` after you stop it**

You told a Claude Managed Agents (beta) session to stop, the model went quiet, and the status still reads `running`. An open workflow run can cause this, and a `user.message` asking the agent to stop its runs addresses it. Without such a run the session would go `idle` and pick up again on your next message. An in-progress tool call may also have finished before the halt, and earlier work or sent data is never reversed. All of this describes the `user.interrupt` event, which cuts off the response at once but ends no run.